A small logistics company runs a remote Model Context Protocol (MCP) server for shipment tracking. Its integration engineer, Dele, keeps a wiki page that tells partners which transport to use and which protocol versions work. Partners read the page by hand, and their software learns nothing from it.

MCP Server Cards fit this job. SEP-2127, the proposal created on 2026-01-21 that reached Final status, introduced them as a standardized, self-contained format for describing MCP servers. A Server Card is a structured metadata document meant for pre-connection discovery, so a client reads it without establishing a connection to the server.

If Dele publishes a Server Card for the tracking server, a partner's client can automatically discover the available transports, the protocol versions and the connection guidance. These are the details that his wiki page currently conveys only to human readers.